**What else gets locked in along with the key?**

*Q: I know encryption changes when I attach our own key to a Claude Platform workspace. I assume every other setting stays adjustable, so we could flip to Legacy ZDR later or switch off anything that got enabled. Right?*

That assumption is wrong on several counts. Once a customer-managed key (CMEK, a key held in your own key management service) is attached, a Claude Platform workspace can't switch to **Legacy ZDR**.

Attaching the key can also turn on Access Transparency for that workspace, and you can't turn Access Transparency off afterward. In addition, a key turns off some features. Because the attachment itself is permanent, find out which features those are before you save the setting.